**Q: I wrote LangChain agents back on the 0.0.3xx releases. I assume the Claude RAG agent notebook works the same way, right?**

Not quite. The Claude Cookbook tutorial "Claude RAG agents with LangChain v1" (March 14, 2024) targets the 0.1.x line, which it calls LangChain v1, and it points out that the preferred way of doing many things changed from 0.0.3xx. Agents were very much part of that shift.

In the tutorial's assessment, initializing and using agents became generally clearer. Plenty of abstractions remain, but you can get closer to the agent logic itself, and you are encouraged to. The tutorial warns that this may confuse you at first. Once you understand the new logic, it can be much clearer than what earlier versions offered.